A database administrator, Yun-seo, likes the idea of Claude Code pressing ahead without small questions. Her hesitation is a cleanup job that includes dropping old tables on a server the whole analytics group uses. Would a faster-moving Claude just do it?

The Proactive output style addresses that case. It is a built-in set of session-wide instructions under which Claude starts work right away and makes reasonable assumptions about routine decisions. Those same instructions tell Claude to check with her in the conversation before an action that deletes data or changes a shared or production system, and dropping tables on a shared server is both.

This check is an instruction Claude follows, separate from permission prompts, and an output style doesn't guarantee that something always happens. If Yun-seo needs a particular command blocked every time, she should use a hook.